**`assistant_response` events for message tool calls in Cowork**

An `assistant_response` event that has a `tool_use_id` records a message that Claude sent to the user in Cowork by calling a message tool, for example to show a code snippet in the middle of a task. The text is in `response`, and the `tool_result` event for that call has the same `tool_use_id`. Cowork logs this separate OpenTelemetry event only if model response text is captured. Otherwise the message has no model response event. The separate event requires Claude Desktop 18.19841.0 or later, and monitoring is available for Team and Enterprise plans.